**The `limit` query parameter of List Plugin Versions**

`limit` is an optional number on List Plugin Versions, the endpoint of Anthropic's Plugins API (Claude Enterprise organizations only) that returns a Plugin's versions. It sets how many items are returned per page. The default is 20, the minimum is 1 and the maximum is 1000. This request asks for 50 versions per page:

```
GET /v1/organizations/plugins/{plugin_id}/versions?limit=50
```